Greta, a .NET developer on Windows, has a `.ps1` file that vets commands before Claude Code runs them. She wants it to launch quickly, without her heavy PowerShell profile, and to be allowed to run as a local script.

A Claude Code command hook, a handler of type `command`, can start it through `powershell.exe` with flags in `args`:

```json
{
  "type": "command",
  "if": "PowerShell(Remove-Item *)",
  "command": "powershell.exe",
  "args": [
    "-NoProfile",
    "-ExecutionPolicy",
    "Bypass",
    "-File",
    "${CLAUDE_PROJECT_DIR}/.claude/hooks/block-rm.ps1"
  ]
}
```

`-NoProfile` keeps her profile from loading, which makes the hook start fast. `-ExecutionPolicy Bypass` permits the local script file to run, except where Group Policy blocks it. If Greta wants the call denied when the script can't run, she sets `onFailure` to `"block"` on the handler.